A code-review bot caches large repository context, and its maintainer must choose between keeping the cache for five minutes or for an hour. His organization holds an existing Priority Tier commitment on the Claude API (reserved tokens per minute, legacy and no longer sold), and he wants to know how each choice drains it.

Anthropic counts input against Priority Tier capacity at these burndown rates, where TTL is the cache's lifetime:

| Token type | Counted per token |
| --- | --- |
| Cache read | 0.1 |
| Cache write, 5-minute TTL | 1.25 |
| Cache write, 1-hour TTL | 2.00 |
| Ordinary input | 1 |

Writing 8,000 tokens uses 10,000 tokens of capacity with the 5-minute TTL and 16,000 with the 1-hour TTL, while reading them back uses 800. The rates reflect the relative pricing of each token type, but they measure capacity: the price of a cache read differs by model.